**Which pieces of a Managed Agents session are deliberately kept out of the sandbox?**

*I'm drawing a trust-boundary diagram for Claude Managed Agents. What belongs inside the sandbox box, and what belongs outside it?*

Put `bash` and the file tools inside. Those are the tools that execute in the sandbox of Claude Managed Agents (beta).

Three items go outside, and that placement is a design decision:

- **The agent loop**, which runs on Anthropic's servers.
- **The session history**, which stays on Anthropic's servers until you delete the session.
- **Vault secrets**, meaning the credentials you store in a vault. An MCP credential never enters the sandbox, and code that reads an environment variable credential sees a placeholder instead.

Treat the boundary as risk reduction only. An agent can still copy data it is allowed to read into its reply or tool output.